Before a launch, a site reliability engineer wants to see how the team's MCP server holds up under heavy traffic. His current method is a shell loop that starts many background requests while he watches a clock.

The MCP Inspector includes load testing, available only in its CLI client. He selects that client with `--cli` and uses `--load`, together with the `--load-*` flags that shape and judge a run. These include `--load-concurrency`, `--load-duration`, `--load-rate`, `--load-scenario` and `--load-max-p99`.

The `mcp-inspector` launcher forwards arguments to one of three clients (web, CLI or TUI), and each defines its own flags. The load flags are not part of the web or TUI clients, so the browser interface that starts by default is the wrong entry point. To see the CLI's help, he runs:

```bash
mcp-inspector --cli --help
```